**Q: My understanding is that only brand-new Claude models get AI-content marking and the older ones are left out for good. Is that right?**

Only the first half is close. Claude models launched on or after August 2, 2026 support machine-readable marking from the day they launch: embedded watermarks in generated text, and Content Credentials (C2PA provenance metadata) in generated files where supported.

Older models are not left out permanently. The EU AI Act includes a transition period for AI systems launched before August 2, 2026, and Anthropic is adding watermarks to outputs from Claude models released before that date, in line with its commitments under the EU Code of Practice on Transparency of AI-Generated Content. Content that a model produced before marking was supported for it may carry no detectable mark.